An operations lead planning review time for her team asks how big the finished document will be when Claude writes a first full report on a stock, and what file type reviewers will receive.

The success criteria for Task 5 (Report Assembly) of the initiating-coverage skill give the figures. The skill is in the equity-research plugin of Anthropic's anthropics/financial-services repository, and it sets these length requirements for the initiation report:

- **Pages**: 30-50, with a minimum of 30
- **Words**: 10,000-15,000, with a minimum of 10,000
- **Charts**: 25-35, embedded
- **Tables**: 12-20

The report is a Word document in DOCX format. Writing in markdown is listed as a pitfall, and no markdown syntax may be visible in the result. A report below 30 pages or 10,000 words does not meet the criteria.